**Q: Our export's row count matches its own manifest, but I suspect that doesn't prove we got all the data. Does Claude for Manufacturing's custom-connector skill agree?**

It does. The skill says such a match proves the file is internally consistent, not that the source query returned everything. Likewise, five checked records verify those five records, not every mapping. A blanket "verified" is forbidden. The status line reads `validated for <scope>` and lists what remains open. Four kinds of check are recorded separately: fields an admin confirmed, records sampled and compared (with how many), transforms checked, and completeness reconciled against an independent count from the source system itself.